A fintech dashboard team has a nightly agent that fixes failing tests, and the test suite shows right away whether a fix worked. They run everything through Claude Opus 5.5 at `high` effort to be safe.

A pass-or-fail signal makes escalation possible: run cheaply first and re-run only the failures at higher effort. Effort is the per-request Claude Platform setting that trades cost for intelligence. On Anthropic's SWE-bench Pro coding subset, Claude Opus 5.5 at `low` first, then `high` on its failures, solved 96.4% to 97.5% across run pairings for about $0.17 USD. Running everything at `high` solved 94.8% to 95.8% for $0.29 USD.

The team's loop has three steps: send each task at `low`, run the tests, and resend failed tasks at `high`. The figures were computed task by task from Anthropic's runs, so the team should confirm them on its own suite.